**List Academy Enrollments endpoint**

List Academy Enrollments is the Claude API endpoint at `GET /v1/organizations/academy/enrollments`. It returns the Academy Enrollments of an organization's members, where one enrollment records how far one member has progressed in one Claude Academy course. The endpoint serves Claude Enterprise organizations without HIPAA readiness enabled, and the credential must be an Admin API key with the `read:academy` scope.

```bash
curl https://api.anthropic.com/v1/organizations/academy/enrollments \
    -H 'anthropic-version: 2026-10-21' \
    -H "Authorization: Bearer $ANTHROPIC_API_KEY"
```